A `remotes` entry with a `headers` array lets a server listed in the MCP Registry ask Model Context Protocol (MCP) clients to send an API key header. In the `server.json` entry below, `type` selects the Streamable HTTP transport, `url` gives the endpoint, which must be publicly accessible, and `headers` declares `X-API-Key` as required and secret. The MCP Registry is in preview, so breaking changes or data resets may occur.

```json
{
  "type": "streamable-http",
  "url": "https://analytics.example.com/mcp",
  "headers": [
    {
      "name": "X-API-Key",
      "description": "API key for authentication",
      "isRequired": true,
      "isSecret": true
    }
  ]
}
```